A lakeside cabin rental sleeps four at most, and its booking code is full of checks that reject "next Friday" as a date or nine as a head count. Those rules can move into the tool definition sent to the Claude API.

Strict tool use (`"strict": True` in the Python SDK) makes inputs follow `input_schema`, and the schema can constrain values as well as types. `"format": "date"` on a string suits fields like `check_in` or `departure_date`, and an `enum` limits an integer to the listed values:

```python
{
    "name": "search_hotels",
    "strict": True,
    "input_schema": {
        "type": "object",
        "properties": {
            "city": {"type": "string"},
            "check_in": {"type": "string", "format": "date"},
            "guests": {"type": "integer", "enum": [1, 2, 3, 4]},
        },
        "required": ["city", "check_in"],
        "additionalProperties": False,
    },
}
```

With `claude-opus-5-6`, input follows this schema when the stop reason is `tool_use`. Only a subset of JSON Schema is supported.